**Q: I've started using Claude Code at work and I seem to be the one everybody asks about it. Is there anything from Anthropic aimed at people in my position?**

There is, and it's called the Champion kit. The Claude Code Champion kit is a playbook written for engineers who advocate Claude Code internally, meaning the people inside an organization who encourage their colleagues to use it. If you're the engineer on your team who fields the questions and wants more people to try Claude Code, you're the intended reader. You can read it on claude.dev at https://claude.dev/champion-kit/.